Should the safety-review feature be pinned on, switched off, or left alone? A developer at a ferry-ticketing company is writing a baseline settings file for several installations of self-hosted Claude Managed Agents and has to choose.

The key is `risk_detection.serve`, which decides whether the server offers risk detection, the feature that flags risky agent sessions. Left unset, it is on whenever the server can run it. To remove the feature from an installation, write this and apply the change:

```yaml
risk_detection:
  serve: false
```

Writing `serve: true` explicitly adds conditions that block startup. The server refuses to start if `retention_age` is below `672h`, if a `mail` section exists with only one of `mail.username` and the password filled in, or if the server is configured for several tenants. The developer should check each installation against all three before pinning the value to `true`.